Why might records of how much a team uses Claude Code still be kept when its prompts and outputs are not stored at rest? Those usage statistics count as productivity data, and productivity data is carved out of zero data retention (ZDR) whenever the organization has turned on metrics logging in Claude Code. Claude Code itself remains ZDR-eligible, but with that logging switched on, the productivity data may be retained.